**Overriding a model's built-in token-spend level for one call**

Every Messages API call to an effort-capable Claude model already runs at some level of thoroughness, because the control is permanently active and falls back to that model's default. Replacing the default for a whole request takes a single field. In the Python SDK, a call to Claude Sonnet 5.5 does it like this:

```python
client = anthropic.Anthropic()

response = client.messages.create(
    model="claude-sonnet-5-5",
    max_tokens=4096,
    messages=[{"role": "user", "content": "Compare queues with pub/sub messaging"}],
    output_config={"effort": "medium"},
)
```

That field is `output_config.effort`.